Timing decides whether a yes counts for a draft: it must come after the user has had the complete draft on screen. That means displaying a draft and writing or publishing it always happen in separate turns, with an explicit approval in between. Skills in the Claude for Manufacturing plugin are told to present the whole draft and halt there. The instruction appears under "A draft, first shown" in the plugin's shared file `approval-gates.md`.